**Q: I'm new to the small-business plugin. What will I actually see on the page when payroll-prep shows me a run?**

By default, the payroll-prep skill in Anthropic's small-business plugin has Claude render the run sheet as an HTML page in the house style. Three figures appear as stat tiles: headcount, total gross and the cash leaving the account. Each person is a row, with hours and pay set in tabular-nums. Every anomaly flag shows as a pill attached to the person it belongs to. When Gusto reports blockers, meaning things that stand in the way of the payroll, they get their own panel written in plain English.